A startup runs a coding helper for its own engineers and also sells a recipe app built on Claude. The founder assumes that one signature will bring both products under Enterprise Frontier Safeguards (EFS), the beta program configured in the Claude Console. Two limits stand in the way.

The first is eligibility. EFS on Claude Platform is open only to eligible organizations, so if Anthropic hasn't approved this one, the startup applies for EFS before anything else. The second is scope. EFS is meant for the organization's internal use only, which fits the engineers' coding helper. The recipe app serves outside people, and the startup can offer EFS to its customers only if Anthropic approves the company to do so.